Existing infrastructure, the features that are available, compliance requirements and pricing preferences together decide how a team should access Claude. Weighing them leads to one of two options. One is a cloud platform, reached through AWS, Google Cloud or Microsoft Azure, where requests authenticate with the platform's own credentials. The other is direct access at `https://api.anthropic.com`, known as the first-party Claude API.